**Q: Halfway through creating my EFS workspace, the Claude Console asked me a question about my end users. I don't want to guess. How do I decide, and what follows if I say No?**

Decide with Anthropic's test for promptable and non-promptable offerings. When the Claude Console shows a question about end users during the creation of an Enterprise Frontier Safeguards (EFS) workspace, apply that test to your offering and give the result as your answer. Choosing **No** leads to one more choice: you either pick a user profile for your whole application or let setup create one, and that sends your answer to Anthropic. Using one profile for the whole application is also one of two routes to getting your first user profile approved.